A genealogy app has a "carry this over" button that copies a sourced paragraph from one of Claude's answers into a new chat as the user's first message, source pointers included. Those new chats return a 400 error on Claude API version `2026-10-21`.

The pointers live in the `citations` array of the copied `text` block. In this version, a `text` block with a non-empty `citations` array is invalid in a `user` message, including when that block is inside a `search_result` block. The button should copy the text and drop `citations`.

The rest of the app's citation handling is unaffected. Claude's earlier replies can still be sent back as `assistant` messages with their citations intact, and parish records supplied as documents or search results can still carry this setting:

```json
"citations": {"enabled": true}
```